While Zoom Phone field names are in transition, an integration can bridge the old names and the new ones with adapters, and anything newly built, whether a feature or a schema, should preferably use v3 naming. Both pieces of advice come from the partner-built Zoom plugin for Claude, where they form part of the compatibility strategy in the phone skill's file `deprecations-and-migrations.md`.